"What happens when the wrong agent asks?" a reviewer writes on the launch checklist for a concert-venue seating agent. The developer needs evidence from logs.

For workload authorization grants (beta) in self-hosted Claude Managed Agents, where the server trades a signed JWT for an agent's OAuth token, two refusal tests supply it. Both are checked by finding the session ID in the servers' logs.

- **Unknown agent:** an agent that the authorization server doesn't know uses the same MCP server entry and vault. The log must show a `cause` of `grant_refused` and an `answer` of `invalid_grant`.
- **Forbidden scope:** the allowed agent uses a test vault whose credential adds only an existing scope that the agent can't have. The log must show `grant_refused` and `invalid_scope`.

Without that result, the scope test passes only if the administrator confirms that the token was issued without that scope.